Every claude.ai project at a sports apparel brand carries a department code. The developer of the monthly chargeback sheet added an assertion that the per-project figures must sum to the company's whole Claude spend, and the assertion fails.

Full coverage of projects doesn't mean full coverage of usage. The codes are project tags, labels on claude.ai projects in a Claude Enterprise organization, which the Admin API (beta) can set. A project's tags count only for usage that happens inside that project, and only in some Claude products. Some usage has no project at all, so no project's tag applies to it.

The sheet needs a line for spend that project tags don't cover. The Claude Help Center article on tracking spend by cost code, `https://support.claude.com/en/articles/18251257-track-spend-by-cost-code-with-project-tags`, covers which Claude products count.